A request can be refused by a Model Context Protocol (MCP) server on Streamable HTTP revision 2026-07-28 because of its headers alone. Leaving out a required standard header (`MCP-Protocol-Version`, `Mcp-Method`, `Mcp-Name`) is one cause. Sending a header whose value disagrees with the matching field of the request body is another, and so is putting invalid characters in a header value. Each of these counts as a header validation failure, which servers answer with `400 Bad Request` and error code `-32020`, named `HeaderMismatch`.